In a greenhouse-sensor company's config files, zero has always meant "no expiry." A developer carried the convention over to the signed token that unlocks a partner's data service and received `400` without an error code.

The request went to the Claude Tag API (beta, Claude Enterprise organizations only) and added an `oauth2_jwt_bearer` credential, for which Claude Tag signs a JSON Web Token (JWT) and exchanges it for an access token. `jwt_lifetime_seconds` sets how long the JWT is valid. It accepts integers from 1 to 3,600 and defaults to 300, so zero is refused. This Python SDK request uses the maximum:

```python
from pathlib import Path
import anthropic

client = anthropic.Anthropic()

credential = client.beta.organization.claude_tag.bundles.credentials.create(
    "capp_011CZkZjLP1cWxj5EtMmdgbq",
    display_name="Partner sensor data",
    allowed_hosts=["api.example.com"],
    auth={
        "type": "oauth2_jwt_bearer",
        "private_key": Path("private-key.pem").read_text(),
        "token_endpoint": "https://login.example.com/oauth2/token",
        "issuer": "greenhouse-client",
        "audience": "https://login.example.com",
        "jwt_lifetime_seconds": 3600,
    },
)
```